A backend developer named Tomás inherited a booking service that runs on Heroku, and his company has decided to leave that platform. He wants help with the move from inside his coding assistant, and he first needs to know whether his current host is covered. The marketplace listing for AWS Startup Advisor, a plugin in the Claude marketplace on claude.com, answers that directly. It says the plugin can migrate a user from four named platforms: Azure, Google Cloud, Heroku or Render. Heroku is on that list, so the listing's claim applies to Tomás's service. A colleague whose side project runs on Render, or a team on Azure or Google Cloud, would be covered by the same statement. The listing describes the plugin overall as putting an AWS Startups Solutions Architect in the coding assistant.